The Resume Generator demo for the Claude Agent SDK creates its resume in two moves once the research is finished. First it generates a JavaScript file that builds the resume using the `docx` library for Word documents. Then it executes that script, which produces the `.docx` file. The demo is part of the anthropics/claude-agent-sdk-demos repository.